**Q: Won't a tool result that shows up several turns after its call wreck prompt caching? It seems like it would rewrite history.**

Usually it doesn't. With async tools on the Claude Messages API, that late result goes at the end of `messages`, so content that is already cached normally stays unchanged. Prompt caching is supported.

Two situations can break the pattern:

- **After an empty response, or a response you left out of the conversation:** the late result can invalidate the cache from the previous result on.
- **Right after a response that ends at a `compaction` block:** the late result can invalidate the cache from the call's latest result before the block on.

If cache hits drop when a late result arrives, look for those two cases.